**Q: A plugin I never installed showed up in my Cowork, and I can't get rid of it. It says something about my organization. What's going on?**

Your administrators most likely made it mandatory. On Team and Enterprise plans, administrators can require certain plugins for everyone in the organization. A plugin is a package that adds things like skills, connectors, agents, or hooks to Claude.

Required plugins install automatically in Cowork, which explains why it appeared without any action from you. They display the message **This plugin is required by your organization**, and you can't remove them. The **Remove** option under **Customize > Plugins** is for plugins that you installed yourself.